Quality, compliance and control are the three things that business-critical applications require, according to a plugin listing on claude.com. The listing claims that teams can keep all three while working at the pace of agentic development, and it credits this to the mabl MCP server, the plugin for authoring, running, editing and analyzing end-to-end tests. The statement is the mabl listing's own claim.